**Q: If I add the Harvest plugin to Claude, does it open up every record in my company's Harvest, or only what I can already reach?**

Only what you can already reach. The Harvest plugin for Claude lets you review the time entries, projects, tasks and invoices that your Harvest account already has access to. It acts as the signed-in person, so that person's Harvest role and permissions decide what it can see. Within that limit, you can look through those four kinds of records from inside Claude. The plugin's tools include `list_time_entries`, `list_projects`, `list_tasks` and `list_invoices`.